`{"type": "auto"}` is the `tool_choice` value to send to Claude Sonnet 5.6 where earlier code forced a tool with type `any` or `tool`. Pair it with a prompt that states when the tool should be used. Under `auto`, Claude Sonnet 5.6 is free to answer with no tool call, so your code needs a path for that outcome. The Messages API request should also set an effort level and leave room for thinking, since the response can otherwise stop before the call is made.

```json
"tool_choice": {"type": "auto"}
```